**Is there a way to look only at one kind of Claude-in-Slack usage, like direct messages, in the per-user token report?**

There is. The `claude_tag_categories[]` filter of the legacy Claude Enterprise endpoint `GET /v1/organizations/analytics/user_usage_report` restricts results to Claude Tag (Claude in Slack) usage in the spend categories you list: `dm`, `engaged`, `monitoring`, `proactive` or `scheduled`. Usage with no category never matches. Add `group_by[]=claude_tag_category` to break out per-category values.

```
GET /v1/organizations/analytics/user_usage_report?starting_at=2026-03-01T00:00:00Z&claude_tag_categories[]=dm
```

This report covers only usage attributed to a user account. Claude Tag usage in Slack channels is left out, and one-to-one direct messages are included only for members who have connected a Claude account.